Rafael, a backend developer on a Mac, has three long Claude Code tasks running in the background. He closes the overview screen to get his shell back, and an unexpected line appears:

```text
Background sessions still running will stop in about a minute. Run 'claude agents' to keep them.
```

The screen he closed is agent view, a research preview feature of Claude Code for dispatching and watching background sessions. The notice means that no supervisor is running. The supervisor is the background service that keeps those sessions working after agent view or the terminal closes, and on macOS and Linux the sessions stop unless a new one connects within about a minute.

Rafael only has to run one command in his shell before the minute is up:

```bash
claude agents
```

That starts a new supervisor, and his three sessions keep running.